Connected MCP servers can expose resources to Claude Code, and Claude has one tool to discover them and another to open them. Discovery goes through `ListMcpResourcesTool`, while reading a particular resource by URI goes through `ReadMcpResourceTool`. One category is excluded from the listing: pages meant for a host application to render, known as MCP Apps UI resources.